An operator of a contract-screening job asks whether last night's run finished and what the bill was. In Claude Managed Agents (beta), both answers can be given without the plan that the agent authored. The same holds for tracking progress: a client notes `workflow_run.created` when a run begins and `workflow_run.status_ended`, with its `result.type`, when it stops. The authored plan, called the dynamic workflow, can stay unread for these purposes, which also saves the paid agent turn that printing it would take.